**New-hire FAQ: Developer API keys for calling Claude**

*What exactly is a Developer API key?*
It is a secret that you generate in the Claude Console and attach to every request you send to Claude. Claude Platform also has an Admin API key, which does a different job: managing an organization. If your goal is to call Claude, the Developer API key is the relevant kind.

*Do I have to have one?*
Not always. Some authentication methods on Claude Platform use no key. A Developer API key fits two situations: a tool insists on a key, or a server has no identity provider available.

*The creation dialog never asks for a "type". Where does it come from?*
It comes from the **Linked account** setting. Select yourself and you get a personal key. Select a service account and you get a service account key. **Not linked** produces a workspace key, which is a legacy type.

*A desktop tool that only I run is prompting for a key. Which type should I paste in?*
A personal key. It acts as you and carries your roles. It works either in a single workspace or across the workspaces where your role permits API use.

*Can the team's overnight job reuse my personal key?*
That job would fail once you were gone, because a personal key stops working when you leave the organization or are removed from it. When a workload is shared or unattended and has to use a key, give it a service account key, which one person's departure doesn't disable.